**An empty `send()` has two uses**

`send()` is the method that sends a turn through the SDK thread helper for Claude's message threads (beta). Go and C# name it `Send()`, and Ruby names it `send_message()`. Called with no messages, it covers two cases. After a `pause_turn` response, it resumes that response. After a stream that ended partway through, it resends the interrupted turn. The second use matters because the helper makes no retry of a dropped stream on its own.